Each morning, a platform engineer opens the Claude Console, reads off his teammates' Claude Code numbers, and retypes them into the team's internal metrics tool. His organization is an API customer, and he would rather have a scheduled job do this.

The Claude Code Analytics API is built for that case. It lets API customers using the Claude Console pull daily per-user Claude Code metrics programmatically, and it is used with an Admin API key.

It is separate from the Claude Enterprise Analytics API, which serves the Enterprise plan and uses a key with the `read:analytics` scope. If the Claude Code Analytics API returns no records, the Console's **Allow Claude Code metrics logging** setting may be off, and an Admin or Owner needs to check it.